**Output tokens on the Claude API: three controls with three jobs**

The length of a Claude API response is not dialed in directly. Claude itself determines when generation is finished, so managing output tokens is mostly a matter of handing it tighter constraints. Three controls are available, and each answers a different problem.

**Effort governs reasoning.** When the spend comes from long thinking blocks or from many exploratory tool calls, effort is the lever to adjust. It is the tool for getting Claude to use fewer tokens working toward an answer.

**The prompt governs the visible response.** When the text shown to the user is longer than needed, ask for a shorter one by describing the exact output shape, preferably with an example. A claims adjuster application could replace a request for a detailed memo with the instruction "Respond with exactly one line and nothing else", followed by the template `DECISION: <APPROVE|DENY|SUPERVISOR|FRAUD> | AMOUNT: $<n> | REASON: <≤20 words>` and a filled-in sample line. The `max_tokens` value stays generous while the prompt does the shortening.

**`max_tokens` guards against runaways.** This parameter caps a single response and should be treated as a safety net, not as a tuning knob. The appropriate value is the size of the largest legitimate response for the task plus headroom. Set that way, it catches the rare job that keeps going and has no influence on everyday output.

To choose among them, identify where the tokens go. Excess thinking or tool exploration points to effort, a wordy final answer points to the prompt, and a rare unbounded response is the case that `max_tokens` exists for.